A user-deleted chat, meaning one that its user removed in claude.ai, remains in the Compliance API's chat list for Claude Enterprise organizations. Its `deleted_at` field is populated, its `name` is empty, and its messages come back without their content. The message content, attached files, tool-generated files and artifacts (structured documents Claude generates inside a chat) were deleted along with it, apart from documented exceptions for content that remains after a delete. Export code should record such a chat as deleted rather than updated.